**How to tell that a Docker Compose MCP tunnel setup run worked**

Success shows in the last line of the log, which reads `init completed successfully`. By then the proxy's server certificate has been written to `data/`, and any certificate authority (CA) that was already in that directory has been kept. All of this is the work of the setup component of a Claude Enterprise MCP tunnel on Docker Compose, which also uses `data/` as the place for the CA that it writes. Rerunning it for a domain or ID correction needs release 3.0.0 or later on a research preview tunnel.